When a plant rearranges its floor and updates the drawing, the schematic in its daily report does not pick up the new drawing on its own. Three things are required: a fresh setup turn in which the plan is read, `Layout version` raised by 1, and a new confirmation of the layout. This is the rule for the floor view in the daily-production-report skill of Anthropic's Claude for Manufacturing plugin, which has no automatic re-reading of changed drawings.